A four-person IT services shop sees a contract larger than anything it has handled. One partner wants to bid because the dollar figure is attractive and sort out staffing afterward.

The grant-rfp-writer skill, part of Anthropic's small-business plugin, warns against winning work the organization cannot deliver. Its gotchas file explains that bad performance damages the past performance record, meaning the history of how earlier contracts went, and calls that record "the asset that wins everything afterward." For a small organization, one bad record closes a lot of doors for years.

The skill handles this before any drafting. Capacity is check 4 of the go/no-go, the review that decides whether to bid, and it comes before fit and odds. Awards paid on a reimbursement basis also get a specific cash-flow question, because floating six months of costs has broken small nonprofits that won.